Two addresses can be edited on each profile that the `ant` CLI for the Claude API keeps, a profile being the named record that holds a sign-in. A developer who needs a URL saved with one profile writes it with `ant profile set` and selects the profile with `--profile`. The two keys that take URLs are `base_url` and `console_url`. The remaining writable keys are `workspace_id`, `organization_id`, `scope` and `client_id`.